`Sam+work@example.com` and `sam@example.com` count as two different addresses, while `SAM@example.com` and `sam@example.com` count as one. That outcome follows from converting only the letters A to Z to lowercase, stripping no dots and no `+` suffix, and demanding a full match. A language's built-in case function is unsuitable, as it might alter letters outside that range. When the result is a mismatch, the account isn't the user's and must not be modified. Apps apply this rule when comparing stored addresses with the `email` claim in Sign in with Claude, which is in beta.